Australia, Canada, Singapore and other APAC jurisdictions have no at-will employment (termination without cause or notice), according to the hiring-review skill in Anthropic's employment-legal plugin (anthropics/claude-for-legal). For Australia the skill points to Fair Work Act minimum notice periods, unfair dismissal protections and the NES. For Canada it names common law reasonable notice, which can be months, along with ESA minimums and wrongful dismissal exposure. For Singapore and other APAC jurisdictions it cites Employment Act and contract-based protections.